**I set the dangerous cloud calls variable on my Agent Proxy. How can I tell it's working?**

Look in the proxy's log. After you set `SELF_HOSTED_AGENT_PROXY_BLOCK_DANGEROUS_CLOUD_CALLS` and restart the self-hosted Agent Proxy, the log should have an `agent_proxy_dangerous_cloud_calls_blocked` line showing the value you set, such as `all` or `secrets,credentials`.

A missing line means the blocks are off, even though the variable is set. Update the proxy in that case, then check the log again. Even with the line present, the blocks are best effort, and the identity's AWS permissions or Google Cloud roles are what you should rely on as the limit.